Zero Data Retention (ZDR) affects how an organization obtains HIPAA readiness on Claude Platform on AWS. Enabling HIPAA readiness in the Claude Console calls for an organization without ZDR. A customer whose organization already has a ZDR arrangement therefore sets up a separate organization in another AWS account. That second organization needs an active private offer for Claude Platform on AWS as well.